A school district's cron job submits a bulk Claude request for lunch menu descriptions, sleeps for a fixed five minutes, and then tries to read the answers. Five minutes was a guess, and the developer wants the script to wait for the real finish.

Jobs on the Message Batches API run asynchronously: most complete within 1 hour, and the maximum is 24 hours. The Python pattern is to poll, asking for the batch's status repeatedly until it has ended:

```python
import time

while True:
    batch = client.messages.batches.retrieve(batch.id)
    if batch.processing_status == "ended":
        break
    time.sleep(10)

for result in client.messages.batches.results(batch.id):
    print(result.custom_id, result.result.type)
```

`client` is an `anthropic.Anthropic()` instance, and `batch` starts as the object returned by `client.messages.batches.create()`. The ten-second pause matches Anthropic's end-to-end example, which also reads results only once the loop has exited.